Orange, a manga startup that uses Claude for English translation, streamlines localization by applying translations to images. Anthropic's case study explains that this eliminates the need for multiple design or translation tools. Translation becomes part of the design process, which simplifies workflows, reduces intermediary steps and makes the localization of manga more efficient.